A knowledge manager at a consulting firm rolled out several connectors and skills for Claude, and she wants to learn which ones colleagues used on the day after the announcement.

She needs two calls to the Claude platform's beta organization Analytics API, one for each kind of item:

```
GET /v1/organizations/analytics/connectors
GET /v1/organizations/analytics/skills
```

Get Connector Usage, the first path, returns usage per connector. Get Skill Usage, the second, returns usage per skill. Both report on a given day, so she picks the day after her announcement for each request. Both also use cursor-based pagination, so if the firm has many connectors or skills, the results arrive in pages and she follows the cursor to collect the rest. To compare several days, she repeats the requests for each day.